An open-source maintainer at a developer-tools company wants to test a release branch of a public plugin repository before the company's Claude Enterprise organization imports it. Merging to the main branch just to find out feels backward.

The Plugins API's `validate_repository` endpoint (Claude Enterprise only) can target the branch. Its JSON body has two fields. `repository_url` is required and is the `https://` URL of a public github.com repository. `ref` is optional and takes a branch name or a full 40-character commit SHA. Omitted or `null`, it falls back to the branch a marketplace synchronization would read, usually the default branch. With the Python SDK and an Enterprise Admin API key holding `read:plugins` or `write:plugins`:

```python
client = anthropic.Anthropic()

report = client.organization.plugin_marketplaces.validate_repository(
    repository_url="https://github.com/example-org/claude-plugins",
    ref="release-candidate",
)
print(f"valid: {str(report.valid).lower()}")
```